An in-house counsel at a manufacturer has taken on trademark work, yet the skill suggestions she receives still concern commercial contracts. She also wants to know what she installed earlier and where it came from.

Three sections of her profile in the Legal Builder Hub, a plugin in Anthropic's claude-for-legal repository, hold the answers. The practice profile lists the practice areas in scope, and the hub uses it to recommend community skills, so that is the place to add her new area. The installed starter pack records which plugins and skills were installed via the hub, each with its install source. Watched registries are the GitHub repositories or URLs from which the hub pulls community skills.

She can see all three by running `/legal-builder-hub:customize`, which summarises each current value and lets her pick one section to adjust.